To prevent abuse of Claude, enforce its usage policies, and meet its legal obligations, Anthropic sometimes needs to know who is behind an account. The check that establishes this is called identity verification. It is being rolled out for a few use cases, and a Claude user who is asked to complete it confirms who they are with a government-issued photo ID.